**First-break pair: why leftover edits hide progress**

The first-break pair is the pair of Claude API requests at which a conversation first fails the preserved-thinking check, used by models such as Claude Fable 5.1 and Claude Mythos 5.2 to tie `thinking` blocks to unedited history. As long as any edit survives on that pair, the number of dropped blocks stays put. The replay probe, run after a single correct fix, will therefore list the same breaks as before. That result is no ground for a revert; the `prefix_diff.py` output for the pair shows whether the fixed edit went away.